Streaming in the Claude API is built on a defined set of event types. The reference for them is `https://platform.claude.com/docs/en/build-with-claude/streaming.md`, which also supplies SDK examples and best practices. A developer adding streaming to an application can use that one page to learn the event types, see how the SDKs work with them in code, and review the recommended practices.